Up to 1,000 IPv4 and IPv6 addresses or CIDR ranges per organization could be registered in the Claude Console under a beta released on November 5, 2026. A request from an unlisted address was refused when it went to a covered service, which narrows the places where someone can use a leaked API key. The refusal applied to covered services only. This feature is the organization's IP allowlist.